**Q: Which files can Claude Code's sandboxed bash tool change? Is that fixed?**

As Anthropic described it on October 8, 2025, the sandboxed bash tool enforces filesystem isolation, a boundary on the directories that Claude can access or modify. The sandbox allows read and write access to the current working directory and blocks the modification of any files outside that directory. The boundary is not fixed. Filesystem isolation is configurable, and you can choose to allow or disallow specific file paths.